A mobile engineer at a bike-rental startup wants the company's web chatbot inside its Android and iPhone apps. Riders should be greeted by name in their own language, and the app should react when a chat ends or passes to a person.

The native mobile wrapper scenario in the Zoom plugin's virtual-agent skill (anthropics/knowledge-work-plugins) gives three steps for Zoom Virtual Agent. First, host the campaign URL in an embedded web view, meaning a WebView or WKWebView. Second, inject customer context into it, such as `language`, the customer's name and profile fields, which gives the chat the rider details she wants it to have. Third, route exit and handoff messages into native app state, so the surrounding app learns what happened inside the web view. In her app, an exit message could return the rider to the map screen.